**Retry behavior in the Anthropic TypeScript SDK**

Retry behavior in the Anthropic TypeScript SDK (anthropic-sdk-typescript) client changed over three releases. Version 0.6.5 (2023-10-11) added retries on 408 Request Timeout and handling of `retry-after` when its value is a date. Version 0.8.0 (2023-10-24) adjusted retries to use exponential backoff. Version 0.28.0 (2024-10-04) began sending a retry count header and allowed that header to be overridden.